**Sharing a workflow with a team**

An orchestration that worked once, such as a fact-check of a report, can be kept and run again by teammates or by other agents. This is possible because a Claude Code dynamic workflow exists as a JavaScript file on disk, open to reading and editing. To make it re-runnable by name across a project, save the file into the project's `.claude/workflows/` directory and commit it.